Under the `/v1/files` path, the Claude Platform Files API handles files on both sides of a Claude Managed Agents session. On the input side, it uploads and manages files that are used as session resources. On the output side, it downloads files that the agent wrote to `/mnt/session/outputs/`. Its operations are Upload, List, Get Metadata, Download and Delete, and the SDK exposes them in the beta namespace under `client.beta.files`.